The Claude Managed Agents caching factor of 1.7, the ratio of uncached to cached token cost, is low because of session length. Sessions in Anthropic's 79-task set on Claude Haiku 5.5 had a median of 4 requests. Most input tokens entered as tool results on the second or third request, which left time for only one or two cache reads. Eight long-context tasks held three quarters of the cost. The figure comes from the October 7, 2026 run, and a second run on October 8 gave the same 1.7.